Three subjects make up the Claude Platform reference called "Model IDs and versioning": model IDs, aliases and pinned snapshots. The page explains how each of them works for Claude models, and its address is https://platform.claude.com/docs/en/about-claude/models/model-ids-and-versions. A model ID is the string that identifies a model on a platform. Claude Opus 4.8, for instance, is `claude-opus-4-8` on the Claude API, Microsoft Foundry and Claude Platform on AWS, while Amazon Bedrock lists it as `anthropic.claude-opus-4-8`.